Support agents at a furniture retailer use Claude to look up orders on an internal server. Seconds after an administrator removed a certificate entry that looked stale, every lookup began to fail.

The retailer reaches that server through an MCP tunnel in Claude Enterprise, and the entry was a certificate authority (CA) that one install of the tunnel stack still used. Revoking a CA takes effect immediately: requests fail on any install that still depends on it. They keep failing until an Owner adds the CA again or the engineer replaces it. Adding it again is ruled out if its key could be exposed.

For this reason, the tunnel check has the engineer list the CA fingerprints that should be there before the Owner compares them with **Certificates** and revokes anything. Only an entry that no cluster or host uses and no Owner recognizes counts as unknown.